A public relations analyst for a running-shoe maker has collected a batch of AI-generated answers. Her director asks how often the company appears in them. She worries about counting one answer twice, overlooking the company's shortened name, and quoting a percentage without saying what it is a percentage of.

In the AI Search & SERP plugin by Automations.app, listed on the Claude marketplace, `ai-brand-citation-visibility` handles this measurement. It measures distinct brand mentions and citations in a declared AI-answer observation set, that is, a stated collection of observed answers. The listing says that it does so with transparent denominators, aliases, deduplication and missing data. These line up with her worries: the denominator is the total behind a rate, aliases are the brand's other names, and deduplication removes repeats. Missing data is treated transparently as well.